**Q: I inherited a Claude Messages API integration that has `tool_configuration` nested inside each MCP server. Is that still how it's done?**

No. That shape belongs to `mcp-client-2025-04-04`, a deprecated version of the MCP connector, the beta feature that lets the Messages API reach remote Model Context Protocol servers. In that version, each `mcp_servers` entry could carry a `tool_configuration` object holding a boolean `enabled` and an array `allowed_tools`:

```json
"tool_configuration": {
  "enabled": true,
  "allowed_tools": ["example_tool_1", "example_tool_2"]
}
```

The migration path goes to the beta header `mcp-client-2025-11-20`. There, tool settings leave the server definition and move into an MCPToolset, an object of type `mcp_toolset` placed in the request's `tools` array. The MCPToolset takes over the job that `tool_configuration` used to do.